An investment committee chair is tired of reports that describe good and bad outcomes in adjectives with no figures attached. She asks what her analysts' template demands. They use the initiating-coverage skill from the equity-research plugin in Anthropic's anthropics/financial-services repository, where Task 5 marks Scenario Analysis as critical and says it must have specific parameters for each scenario. The section has four parts: a Bull Case of 500-700 words, a Base Case of 300-500 words, a Bear Case of 500-700 words and a Scenario Comparison of 200-300 words. Each of the three cases states a probability, key assumptions and a rationale. Each also gives three per-share values: a DCF (discounted cash flow) value, a trading comps value and a target. A case that lacks any of these does not meet the specification.